**Skills over MCP**

Skills over MCP lets an MCP (Model Context Protocol) server provide skills to Claude Code alongside its tools. It works for three kinds of server: claude.ai connectors, servers you add yourself, and servers that come from plugins. MCP skills require Claude Code v2.1.331 or later. Skills that come from claude.ai connectors have a higher minimum and require v2.1.347 or later.